Where should the work begin when the only raw material is one long annual report? Hannah, an analyst at a shipping firm, wants Claude to answer colleagues' questions about individual departments, and she has the report as a single block of text.

A retrieval-augmented generation (RAG) pipeline, which finds relevant passages and supplies them to Claude with a question, opens with two steps in a fixed order. First, the source document is broken into manageable chunks. In Claude Academy's example, the chunks are a Medical Research section and a Software Engineering section. Second, an embedding model converts each chunk into a numerical embedding, a list of numbers that can later be compared with others. Hannah would therefore split her report first, perhaps into one piece per department, and then run every piece through the embedding model so that each chunk has an embedding of its own.